The rescale pattern for Claude API coordinates takes three statements in Python. First recover the size of the image Claude processed with `resized_size`, then divide the returned point by that size, then multiply by the upload's dimensions. The limits below are the standard resolution tier's; a high-resolution-tier model takes 2576 and 4784. For a 1075x1520 A4 upload, (462, 653.5) becomes (537.5, 760.0).

```python
import math


def count_image_tokens(width: int, height: int) -> int:
    return math.ceil(width / 28) * math.ceil(height / 28)


def resized_size(
    width: int,
    height: int,
    max_edge: int = 1568,
    max_tokens: int = 1568,
) -> tuple[int, int]:
    def fits(w: int, h: int) -> bool:
        return (
            math.ceil(w / 28) * 28 <= max_edge
            and math.ceil(h / 28) * 28 <= max_edge
            and count_image_tokens(w, h) <= max_tokens
        )

    if fits(width, height):
        return (width, height)
    if height > width:
        resized_h, resized_w = resized_size(height, width, max_edge, max_tokens)
        return (resized_w, resized_h)

    aspect_ratio = width / height
    lo, hi = 1, width
    while lo + 1 < hi:
        mid = (lo + hi) // 2
        if fits(mid, max(round(mid / aspect_ratio), 1)):
            lo = mid
        else:
            hi = mid
    return (lo, max(round(lo / aspect_ratio), 1))


original_width, original_height = 1075, 1520
max_edge, max_tokens = 1568, 1568
x, y = 462, 653.5

resized_w, resized_h = resized_size(original_width, original_height, max_edge, max_tokens)
rel_x, rel_y = x / resized_w, y / resized_h
print((rel_x * original_width, rel_y * original_height))  # (537.5, 760.0)
```